**Q: I want my app to star a Zoom Team Chat channel for someone, and I've searched the scope names for "star" with no luck. What am I missing?**

The scope name doesn't contain that word. Starring or unstarring a channel or a contact user uses `team_chat:update:chat_control`, so one granular OAuth scope covers both directions and both kinds of target.

You'll find it under the Chat Sessions heading of `granular-scopes.md`, the scope reference in the Zoom plugin of Anthropic's knowledge-work-plugins repository. The other endpoint in that group lists a user's chat sessions and uses `team_chat:read:list_user_sessions`.

Both scopes also come in an admin form: `team_chat:update:chat_control:admin` and `team_chat:read:list_user_sessions:admin`.